**I uploaded the test file to storage with curl, but my Claude connector's tool never ran. Did I miss a step?**

Yes, the tool runs on a second call. Under the experimental MCP files extension (`io.modelcontextprotocol/files`), the first `tools/call` only gets an upload request back. After the file is in storage, send that first call again with two edits: change `"id": 1` to `"id": 2`, and add `"requestState"` beside `"name"` in `params`, set to the value that your server returned.

```
"id": 2, "method": "tools/call", "params": {
  "name": "save_to_folder",
  "requestState": "...",
```

Leave the arguments as they were, because a changed argument should get error `-32602`. The tool then runs, and your server responds with its result.